**Reminding a tool loop when the beta is off**

A data-cleaning agent needs to hear "report row counts" each time tool output comes back, and its Claude API integration does not send the `mid-conversation-system-clear-at-2026-08-21` beta header. The prompt cache can still be kept, on the condition that no previous reminder is ever taken out of the history. Each new user message lists its `tool_result` blocks first and then ends with the reminder, while older turns keep theirs. The reminder itself is an ordinary text block placed after the tool results:

```json
{"type": "text", "text": "Report row counts."}
```